An integration that reads claude.ai Security posture events with an organization's own key stops working if that organization is deleted, because its keys stop working at deletion. The records themselves are not removed. Attestation activities, which log who attested to a security control and when, stay in the Compliance API Activity Feed after the organization is gone. The feed retains activities for 6 years.